**Q: Caching is supposed to save money, so putting a prompt into Claude's cache must be cheaper than sending it normally, yes?**

It's the reverse: the write costs more than ordinary input, and the low rate applies to later reads. Across Claude's model price list, writing a prompt prefix to the 5-minute prompt cache works out to 1.25x the base input price, and writing it to the 1-hour prompt cache works out to 2x. The 1-hour option is the most expensive of the three.

Claude Opus 5.6 shows the pattern. Per million tokens, it charges $4 for base input, $5 for a 5-minute write and $8 for a 1-hour write. Reading the prefix back costs $0.20 on that model. Unlike the write ratios, the read multiplier differs between models.